**What learners build in "AI Fluency for Scientists (beta)"**

"AI Fluency for Scientists (beta)", a Claude Academy course, has learners build three things. The first is a workspace where Claude already knows their research, so they can stop explaining it. The second is an agent that finds the new papers in their field and reports every week. The third is a five-task benchmark that shows whether a new model is better at their work.